**Thinking signature rejection in Claude Code**

A thinking signature rejection is the upstream provider's refusal of the signature on a thinking block from an earlier turn. It includes a `400` whose message says the block is `bound to a different conversation`. When Claude Code receives this rejection through an LLM gateway, it removes earlier thinking blocks from the request, retries, and keeps those blocks out of every later request. Thinking itself stays on, so new responses still include thinking.